**Questions to answer before enabling US-only inference on Claude Enterprise**

Claude Enterprise's US-only inference setting decides where inference happens, inference being the computation a model performs to answer a request. These questions show whether the setting fits what an organization wants and what to do first.

**Is the goal to have Claude apps run inference in the US?** The setting does this. Once it is on, every Claude app runs inference on US servers.

**Is the goal to decide where data is stored?** The setting doesn't control that.

**Is the goal to decide where connectors process data?** Connectors link Claude to other services, and where they process data is also outside the setting's control.

**Does the usage go through the Claude API?** US-only inference doesn't apply to the Claude API.

**Which models are in use?** Claude Opus 4.6, Claude Sonnet 4.6, and later models carry a price multiplier: their usage is billed at 1.1x standard API rates during the time the setting is on.

**Does the contract include US-only terms, or did the organization previously opt out of global routing?** If the answer to either is yes, Anthropic's advice is to contact the account team and confirm settings and pricing before changing anything.

**Where is the switch, and what state does it start in?** The default is off. It is turned on under Organization settings > Data and privacy > US-only inference, and Claude Enterprise organizations on usage-based plans can do this themselves.